Section 10.1.6 (Safety Oversight) of the FDA/NIH clinical protocol template in Anthropic's clinical-trial-protocol skill tells the writer to clearly identify the type of safety oversight and any known responsibilities for overseeing safety and data integrity. The protocol should describe the composition of the Safety Monitoring Committee (SMC) or Data Safety Monitoring Board (DSMB), the frequency of interim data review, the final data analysis and the method of reviews. Further detail on DSMB membership, responsibilities and administration goes in a separate DSMB Charter.